A treasury associate knows the ticker of the coin she wants cost-basis figures for, but the export asks for an internal identifier she has never seen.

The Cost Basis Inventory report in TRES Finance (`COST_BASIS_INVENTORY`) requires exactly one asset-class id, passed in `children_Asset_AssetClass_In: [String]`. The tres-report-create skill, from the TRES Finance plugin for Claude Code, documents how to look that id up in the GraphQL API:

```graphql
query { assetClass(limit: N) { results { id name symbol } } }
```

`N` stands for the number of results to return. Each result carries an `id`, a `name` and a `symbol`, so she can find her coin by name or symbol and use its `id`. The lookup matters because the report finishes with `status: ERROR` when the asset class is missing or when more than one is given.